**Q: what does artifact_version_id look like? plain number?**

A: It isn't a bare number. On the Compliance API's Download artifact content endpoint, part of the Claude API, `artifact_version_id` is a string holding a tagged ID. An example of the format is `claude_artifact_version_abc123`. Use the whole string, including the `claude_artifact_version_` part, as the path segment in `GET /v1/compliance/apps/artifacts/{artifact_version_id}/content`. With the example value filled in, the path becomes:

```
/v1/compliance/apps/artifacts/claude_artifact_version_abc123/content
```

That ID refers to a version of an artifact, and the call returns that version's full text content.